**Q:** I'm laying out a three-person call with the Zoom Video SDK on Windows. I figured I could create one window and pass its handle to every participant's video subscription. That works, right?

**A:** No, the rule is one HWND (window handle) per video stream. The singleton hierarchy guide in the Zoom plugin of Anthropic's knowledge-work-plugins repository gives the local user and each remote user a separate window. Each handle is then passed to that user's `GetVideoCanvas()->subscribeWithView(...)` call:

```cpp
// Each user needs their own window
HWND selfWindow = CreateWindow(...);
HWND user1Window = CreateWindow(...);
HWND user2Window = CreateWindow(...);

myself->GetVideoCanvas()->subscribeWithView(selfWindow, ...);
user1->GetVideoCanvas()->subscribeWithView(user1Window, ...);
user2->GetVideoCanvas()->subscribeWithView(user2Window, ...);
```

Showing yourself and two remote participants therefore takes three windows.